A configuration file for a pharmacy-chain shift planner asks for the identifier of the Claude project area it runs in. The developer knows only the area's display name, and his scripted listing omits the built-in one that the company started with.

He needs a workspace ID, which begins with `wrkspc_`, as in `wrkspc_01JwQvzr7rXLA5AGx3HKfFUJ`. Two places provide it.

The quick route is the Workspaces page in the Claude Console, at `platform.claude.com/settings/workspaces`. Its **ID** column shows each identifier, and the page lists the default workspace, the one every organization has, along with the others.

The programmatic route is List Workspaces in the Admin API, which requires Admin API credentials. It includes the default workspace only when the request passes `include_default=true`, which explains the gap in his listing. Adding that parameter makes the default workspace and its ID appear.